Mei teaches an evening course on developer tooling. A student asks how an assistant can write a sensible commit without someone pasting in the changes by hand, and she looks for a small real example.

She picks `.claude/commands/commit.md` from the claude-agent-sdk-python repository, a Claude Code custom slash command that creates a git commit. Its Context part pulls in repository state by writing a command in backticks after an exclamation mark:

```
- Current git status: !`git status`
- Current git diff (staged and unstaged changes): !`git diff HEAD`
- Current branch: !`git branch --show-current`
- Recent commits: !`git log --oneline -10`
```

Mei walks through the four lines: the first gives the status, `git diff HEAD` covers both staged and unstaged changes, the third names the branch, and the last supplies recent commits. Claude is then told to base its commit on those changes.